**Identity & Access set to Manage on a Claude Enterprise custom role**

Identity & Access is one of the admin areas on the Permissions tab of a Claude Enterprise custom role. When it is set to Manage ("Can manage"), the role's members can create and edit groups and roles, and that includes the definition of their own role. Members holding this permission can therefore expand their own access. It should be reserved for trusted security and IT administrators.